**Q: Codegen just added a new field to the `message_delta` stream event. What do I have to do in the SDK, and why would anything go wrong?**

A: The risk is in the accumulators, the code in the Claude SDKs that builds up a message from a stream. According to the shared rules in the anthropic-sdk-rust CLAUDE.md, they copy the `message_delta` fields by hand, and a missed field is dropped quietly. That is why the list of fields needs a tripwire test. When codegen adds a field, handle it for stable and for beta first, and then update the tripwire.